`claude-mythos-preview` (Claude Mythos Preview) accepts effort, the parameter that sets how many tokens a response consumes, when it is used through the Claude API. The cloud platforms do not repeat that listing. The effort model lists for Amazon Bedrock, Amazon Bedrock (bedrock-runtime), Claude Platform on AWS, Claude Models on Google Cloud and Microsoft Foundry all leave Claude Mythos Preview out.